`ant`, the command-line tool for the Claude API, differs from `curl` in how a request body is put together. With `curl` the developer writes JSON by hand, whereas `ant` assembles the body from typed flags or from YAML supplied on stdin (standard input). List endpoints are a second difference, because `ant` paginates them automatically. Typed flags look like this:

```bash
ant messages create \
  --model claude-opus-5-6 \
  --max-tokens 1024 \
  --message '{role: user, content: "Hello, Claude"}'
```